A district technology coach is reviewing how an assistant should handle vague requests. Her test case is a teacher who writes only that he needs a lesson for next week, with no grade, subject or topic. She asks whether Claude should question him first or bring in its lesson-planning instructions first.

The description of `k12-lesson-plan-creation`, a skill in the anthropics/k12-teacher-skills repository, settles the order: "Load this skill BEFORE asking the teacher any clarifying question about grade, subject, topic, standard, or timing." That holds even if grade, subject or topic isn't yet stated. The skill has its own rules for clarifying. In Step 1, Claude asks at most 2 clarifying questions, picks them by the priority ranking in the subject's reference file, and silently applies that file's defaults to everything else.